**Where an accessibility tree read starts, and in which tab**

A page read in the Claude Messages API's browser toolset begins at the page root of the active tab unless told otherwise. Starting lower in the tree means supplying an element reference as `ref`, and reading another tab means supplying `tab_id`. Two further fields, `depth` and `filter`, complete the set. None of the four is required, and each accepts null. Together they form the input of the `read_page` tool.

```json
{
  "ref": "ref_7",
  "depth": 10,
  "filter": "interactive"
}
```